**Q: With programmatic tool calling, the code execution container runs my tools for me, right? So I can delete my tool-running code?**

Keep it. The container runs the script that Claude writes, but your own code still runs your tools. When the script calls a tool, the Messages API response arrives with `stop_reason` set to `"tool_use"`. Your code runs the tool and returns the result, along with the container's ID. The result then goes to the script, not to Claude, which sees only what the script prints.

Make sure your handler processes every tool call in a response. The script can run tools in parallel, so one response can hold more than one call.